In Omar's support console, staff often send a second message to the agent while it is still working on the first. He clears the "pending" badge on the oldest message each time a result arrives, and badges get stuck when one turn answers two messages.

The TypeScript Agent SDK names the messages that a turn answered on `SDKResultMessage`, its final result message. `user_message_uuid` is the `uuid` of the message you sent that the turn answered. `user_message_uuids` lists the `uuid`s of every message you sent that Claude Code answered in that turn, which is the field Omar needs. He sets a `uuid` on each `SDKUserMessage` he sends and matches on it.

```typescript
function clearPending(result: SDKResultMessage, pending: Set<string>) {
  for (const id of result.user_message_uuids ?? []) pending.delete(id);
}
```

Both fields are optional and can appear on the success arm or the error arm.